**An unlimited container gets a smaller read limit than a 6 GiB one**

No memory limit at all gives a self-hosted Claude Managed Agents server on Docker Compose an event read limit of 512 MiB, half of the 1 GiB that a 6 GiB limit provides. Since a turn that reads a thread larger than the read limit ends its session, the difference affects long sessions. Having no limit is the default for the Compose deployment. To change that, begin by assigning 6 GiB or more of memory to the `cma-server` service in `docker-compose.yml`.